A pull request for a beekeeping logbook app saves thirty lines by calling a function that its author found while reading the Anthropic Go SDK's code. The function compiles from outside the package, yet nothing describes it as something applications should use. The reviewer has to decide whether the saving is safe.

It carries a specific risk. The SDK generally follows SemVer (semantic versioning), with an exception for library internals that are technically public but not intended or documented for external use. Backward-incompatible changes to those internals may ship as minor versions, so code that depends on them can break without a major version change.

The reviewer asks for the documented surface instead. If the goal was to reach something untyped in the Claude API, the SDK has supported tools: `option.WithJSONSet()` for undocumented body parameters, `message.RawJSON()` for a whole raw response, and `client.Post` for undocumented endpoints.